**What symptoms tell me that my app is missing Claude's progress updates?**

Watch for two. The first is an agent interface that falls silent while Claude works through a long run of tool calls, so the task seems stalled. The second appears after a change of models: notes that used to show up as text between tool calls are no longer visible.

Progress updates address both. They are short notes that Claude writes between tool calls about its findings and next step, returned in thinking blocks that are empty by default. On the Messages API with a supported model, for example `claude-sonnet-5-6` or `claude-opus-5-6`, set `thinking.display` to `"updates"`, include the `thinking-display-updates-2026-08-18` beta on each request, and display the thinking blocks that contain text.